A browser-testing agent already has a home-made tool called `wait` that sleeps a few seconds while a page loads. The developer now wants the agent to keep working during a full regression suite, and she assumes that her existing tool satisfies the platform's requirement.

It doesn't. Async tools on the Messages API (Claude Opus 4.8 and newer) let a slow call be answered as running and completed later, and they need the wait tool declared in `tools`:

```json
{ "type": "wait_20261101", "name": "wait", "max_wait_seconds": 600 }
```

A custom tool that happens to be named `wait` isn't accepted as that tool. The two also can't sit together in `tools`. Since the wait tool's `name` is always `wait`, the custom one has to change. She renames hers to something like `pause_for_page_load` and adds the entry above.